**Q: Which package managers show up in an Anthropic Cloud environment's config when I list environments with Terraform?**

Six. In the `anthropic_beta_environments` data source of the Anthropic Terraform provider (public beta), `items.config.cloud.packages` is the package manager configuration, and it lists the packages to install per manager, each as a List of String. They are `apt` for Ubuntu/Debian packages, `cargo` for Rust, `gem` for Ruby, `go` for Go, `npm` for Node.js and `pip` for Python. The block also has a `type` String, the package configuration type, whose only available value is "packages". All seven attributes are read-only in this data source.